**Pull Request Description: Make the Travel Agent's Requests Append-Only**

*Service:* itinerary agent, Python, Claude API, Claude Sonnet 5.5.

**Why.** Claude Sonnet 5.5 has preserved thinking: a `thinking` block stays valid only while the `system` prompt, `tools` and earlier messages match what produced it. Our conversations were losing reasoning after the second turn.

**How the causes were found.** We first searched the repository for the usual offenders, with `SKILL_DIR` set to the Claude API skill's base directory:

```bash
python3 "$SKILL_DIR/shared/preserved-thinking-migration/prefix_diff.py" --scan
```

We then gave the same script consecutive captured request bodies. It ignores everything the check does not compare and labels each difference in the API's own terms. It ran with no credentials and no installed packages beyond Python 3.

**Changes.**

1. *Budget reminder.* We injected a reminder each turn and stripped it on the next. That is a Tier 2 (fixable) break, now handled with the append-only recipe.
2. *Itinerary state.* The current plan was re-rendered at the tail of every request. Updates now arrive as new turns.
3. *`search_hotels` schema.* The builder regenerated this tool's description and schema per request under one name. We are not using the `inline-tools-2026-09-15` beta, which would let a `tool_addition` deliver a new definition. The first-sent bytes are therefore frozen for the life of each conversation.

**Known trade-off.** A frozen definition can go stale mid-conversation. If a changed definition is needed in a running conversation, the other option without the beta is to offer it under a new tool name.